A school district's IT developer has an agent that runs every Monday to assemble the cafeteria ordering list from a supplier's system. One week no list arrived. He could not tell whether the run never began or the supplier login had gone stale.

Claude Managed Agents (beta) has webhooks, meaning notifications sent to his server, that cover both possibilities. For scheduled runs that fail to start a session, he subscribes to `deployment_run.failed` and `deployment.paused`. For the login, if the agent reaches the supplier through an MCP server using OAuth, he subscribes to `vault_credential.refresh_failed`, which surfaces MCP OAuth credentials that cannot refresh.

With all three subscriptions in place, the webhook name tells him where to look first: at the scheduled deployment or at the credential. His handler verifies the signature on each delivery.